Setting `include_inherited=true` on the workspace list endpoint of Claude's Rate Limits API (`/v1/organizations/workspaces/{workspace_id}/rate_limits`, part of the Admin API) changes which rate limit groups appear in `data`. The array holds one entry per group that both applies to the workspace and has an organization-level value. A group is included even when the workspace has no override on it. For a model group, which is a set of models sharing limits, "applies" means the workspace can access at least one of the group's models.